Picking names for a team of agents in a Claude Managed Agents multiagent session (beta) follows two rules: each name appears only once on the roster of agents the coordinator can spawn, and the word `self` is avoided as a name. The coordinator's own name can occupy a place on that roster too. If a coordinator called "Engineering lead" can spawn copies of itself, those copies are listed as "Engineering lead", and the roster entry that provides them is `{"type": "self"}`.